**Do I need the Design plugin to prototype in Claude Cowork?**

*Our admin controls plugins and hasn't enabled the Design one. I assumed that means I can't build a clickable prototype in Cowork yet. Right?*

No, you can go ahead without it. The Design plugin for Claude Cowork ships with a skill called /design-handoff, which generates developer handoff specs from a design. It comes already structured to read a flow description and a component library and produce a wired, clickable HTML build. That saves you some setup, but the plugin is optional. When an admin manages plugins and Design isn't available yet, skip it and write a plain prompt asking Cowork to build the clickable prototype from your library. That prompt works without the plugin.